Claude Sheets is one of the artifact types Anthropic added to Claude, announced alongside Claude Whiteboards and Claude Data. In it, a team and Claude build spreadsheets together. The work covers collaboratively organizing data, creating and editing formulas, and moving across multiple tabs of the same spreadsheet.